Informed-consent agreements, benefit-sharing agreements and country-specific collection permits are the provenance safeguards Basecamp Research cites for the training data behind EDEN, the biological foundation model that Claude reaches through the EDEN by Basecamp Research connector. The company says the agreements cover the collection of every sequence, and that each one can be traced to its collection permits. The dataset these assurances describe is BaseData.